Curious whether anyone at Anthropic ever opens content from her genealogy-story app, a developer considers keeping a hand-made list by asking periodically.

Claude Platform has a record for this, called Access Transparency. Each time someone at Anthropic views the organization's data, an `anthropic_access` event is produced, so one view corresponds to one event. The events arrive in the Compliance API Activity Feed. Reading them requires the Compliance API to be on and a key that can read the feed.

Coverage has limits that she should note next to any count. An event is recorded only where Access Transparency covers the access, and it does not cover every piece of data in an organization. Automated safety monitoring, which checks prompts and responses for misuse without any person seeing them, creates no event either.